To control spending, the developer of a bike-share rebalancing agent cut the reply limit on every request. Replies from Claude Sonnet 5.6 got shorter, while the planning notes from Claude Opus 5.6 stayed long and expensive.

Those notes come from the advisor tool, a Messages API beta (header `advisor-tool-2026-03-01`) where an executor model consults a stronger advisor. The request's top-level `max_tokens` places no bound on advisor output, which is the advisor's biggest cost driver. The cap belongs inside the tool definition, where it covers thinking plus text for each call:

```python
# Python
tools = [
    {
        "type": "advisor_20260301",
        "name": "advisor",
        "model": "claude-opus-5-6",
        "max_tokens": 2048,
    }
]
```

This option is for the Messages API. In Managed Agents, the advisor has no `max_tokens` option.